**The Synthflow plugin for Claude: what it connects and what it contains**

Synthflow AI is a platform for voice agents, also called voice assistants. The Synthflow plugin, listed in the Claude plugin marketplace, links Claude Code to that platform. The link runs through an MCP (Model Context Protocol) server, the component through which Claude reaches the outside service, and Synthflow itself hosts this server.

According to the marketplace listing, the connection lets a user do three kinds of work from Claude:

- **Building:** creating voice assistants and configuring them.
- **Managing:** handling phone numbers, calls, knowledge bases and actions.
- **Testing:** running agent simulations.

Beyond the connection to the hosted server, the plugin ships three further parts. Two of them are skills, each aimed at one review task. The skill named call-review deals with calls that an agent has already handled, and the skill named prompt-review deals with the prompt written for a voice agent. The third part is a docs-search connector.

The docs-search connector serves a different purpose from the two skills. It reviews neither calls nor prompts; it lets Claude look up how Synthflow is set up and what features it has. The listing states that these lookups work without signing in, a condition that it attaches to the docs-search connector specifically.